Checking that a monitoring destination works may look harmless, but a Claude Console organization treats it as an Admin API sensitive action, so `POST /v1/organizations/telemetry_destinations/{destination_id}/test` calls for an `org:admin` access token. The same token is expected, under `/v1/organizations`, for adding a destination (`POST /telemetry_destinations`), changing or deleting one (`POST` or `DELETE /telemetry_destinations/{destination_id}`), and adding or removing a workspace on one (`POST` or `DELETE /telemetry_destinations/{destination_id}/workspaces/{workspace_id}`). These are the requests for OpenTelemetry destinations.